**Q: I administer Claude for our company. Can I decide centrally which sites Claude in Chrome works on, or does it depend on what each employee approves?**

On Team and Enterprise plans, admins can configure organization-level controls for Claude in Chrome. Two kinds affect site access:

- **Allowlists** restrict Claude to accessing only approved sites.
- **Blocklists** prevent Claude from accessing specific sites, regardless of user permissions.

An allowlist fits when you want to name the only sites Claude may use. A blocklist fits when you want to rule out particular sites. Since a blocklist applies regardless of user permissions, an employee choosing "Always allow actions on this site" doesn't give Claude access to a blocked site.